A newsroom developer has Claude read web pages for a fact-checking tool written in Python. She wants oversized pages to be recognized as their own kind of failure, and she wants to configure URL sources both for direct API calls and for an agent on Managed Agents.

The web fetch tool gained these pieces in three releases of the Anthropic Python SDK:

- Version 1.5.0 (2026-09-10) added the `content_too_large` error code for the `web_fetch` tool.
- Version 1.6.0 (2026-09-15) added `url_sources` to the web fetch tool.
- Version 1.12.0 (2026-10-07) added `url_sources` to the Managed Agents `web_fetch` tool config.

Her error handler can check for `content_too_large` from 1.5.0 onward. The gap between the last two releases matters to her: 1.6.0 covers `url_sources` on the tool itself, while her Managed Agents configuration needs 1.12.0 or later.